**`human_review_on_with_external_storage`** is an error code from the Claude Admin API, returned when a request to attach an Amazon S3 bucket to a workspace under Enterprise Frontier Safeguards (EFS, in beta) fails. It means Anthropic Human Review is on. To fix it, set `human_review` to type `disabled` in the same request that attaches the bucket, as in this Python SDK call:

```python
import anthropic

client = anthropic.Anthropic()

workspace = client.beta.organization.workspaces.update(
    "wrkspc_01JwQvzr7rXLA5AGx3HKfFUJ",
    inference_data_privacy={
        "safeguards_storage": {
            "type": "external",
            "external_storage_id": "estrg_01SDCCSbTxrXDpWc1phhtcfK",
        },
        "human_review": {"type": "disabled"},
    },
    betas=["efs-2026-10-01"],
)
```